**`fallbacks` offers a second attempt, not a guaranteed answer**

The beta `fallbacks` parameter tells the Claude API to re-run a declined request on another model within the same call. The fallback model is able to refuse as well. When the final response has `stop_reason` equal to `"refusal"`, each model in the chain declined. Python code therefore still needs a refusal branch:

```python
response = client.beta.messages.create(
    model="claude-fable-5-2",
    max_tokens=16000,
    betas=["server-side-fallback-2026-07-01"],
    fallbacks=[{"model": "claude-opus-4-8"}],
    messages=[{"role": "user", "content": "..."}],
)
if response.stop_reason == "refusal":
    print("The whole chain refused")
```